**`allow_any_value` came back `false` for a tag key. Finance just issued a new code. What now?**

With `false`, shown as **Predefined values only** in claude.ai, a Claude Enterprise project tag key takes nothing but the values on its own list, so the new code has to go onto that list first. Use the beta Admin API with an Enterprise Admin API key that has `write:project_tags`, and identify the tag key by its ID, not its name. In Python:

```python
import anthropic

client = anthropic.Anthropic()

tag_value = client.beta.organization.apps.project_tag_keys.values.create(
    "tkey_011CApj74oBi3YEPAowfXi4W",
    value="CC-4410",
)
print(tag_value.value)
```

The client reads the key from `ANTHROPIC_API_KEY`, and the SDK sends the `ce-project-tags-2026-10-09` beta header for you. Whatever value you add becomes visible to everyone in the organization, so it must contain nothing sensitive.